Closing the gaps between code, configuration, and legacy components before an outsider finds a way through depends on tracing how those pieces interact. An organization that does this is looking at its own systems as a skilled attacker would. According to Anthropic, organizations can take that view as models with the capabilities of Claude Mythos become part of everyday security work. The statement appeared on October 6, 2026, in Anthropic's article about how security teams at Comcast and Booz Allen used Claude Mythos-class models.